**Briefing for a new teammate: fallback credit across clouds**

You'll be maintaining Claude integrations on more than one platform, so here is how fallback credit applies to them.

Retrying a refused conversation on another model normally means paying to cache it a second time. Fallback credit, a beta feature with the header `fallback-credit-2026-07-01`, removes that double payment. The refusal carries a credit token, and the retry redeems it. The feature itself is free. The tokens that the refused request read from its cache get the fallback model's cache read price, which differs by model, in place of its write price. The rest of the retry is billed as usual.

Every platform that offers it does so in beta:

- Claude API
- Claude Platform on AWS
- Microsoft Foundry
- Claude Models on Google Cloud (Anthropic managed)
- Claude Models on Google Cloud (Google managed)
- Amazon Bedrock, including bedrock-runtime

The last two entries deserve extra attention. Workspaces don't exist on them, so the token is bound to the caller identity instead.

Model support, grouped by family, is as follows:

- Fable: `claude-fable-5-2`, `claude-fable-5-1`, `claude-fable-5`
- Mythos: `claude-mythos-5-2`, `claude-mythos-5-1`
- Opus: `claude-opus-5-6`, `claude-opus-5-5`, `claude-opus-5`
- Sonnet: `claude-sonnet-5-6`, `claude-sonnet-5-5`

To see the credit in a retry's response, look at `usage`. `cache_read_input_tokens` rises and `cache_creation_input_tokens` falls by the same number. The write to the cache still takes place, so later turns on the fallback model can read from it.